**How Claude Code Spread Inside Ramp's Engineering Team**

Ramp is a financial operations platform. Its spend management solutions enable merchant-level restrictions, automated approval workflows and streamlined expense processing. Anthropic's customer story on Ramp describes the company as known for an engineering-first approach and for shipping new features almost every other day.

The engineering team evaluated multiple AI coding assistants and found that Claude Code offered capabilities that matched its development needs. Two qualities mattered most to the team, effective tool integration and strong code suggestions, and the team felt that these set Claude Code apart from other AI models.

Adoption started with individuals experimenting and quickly grew into a grassroots movement. Austin Ray, Senior Software Engineer at Ramp, explained the mechanism: "Engineers would try it on their own and have such a transformative experience that they felt compelled to share with their colleagues. That initial experience created enthusiasm that spread further across our organization."

Usage figures in the customer story reflect that spread. Many engineers used Claude Code daily and nearly 50% used it weekly, a number headlined as 50% weekly active usage across engineering. Anthropic's account presented this as a high retention rate.

Vendor support was a further factor. Ray called the partnership with the Anthropic team "exceptional." Ramp's engineers had direct communication channels for flagging issues as they arose, and Ray said the response had consistently been swift and effective. In his account, that support built trust in both Claude Code and the relationship with Anthropic, which made it easier for Ramp to expand its use of the tool with confidence.